**Recipients that own IP are more likely to push back**

Understanding the posture, counter-asserting and filing for a declaratory judgment are three responses that Anthropic's ip-legal plugin considers more likely from a cease-and-desist recipient that owns IP itself. What matters is whether the recipient has registered marks, patents or copyrights in adjacent classes. A quick search of USPTO TESS / TSDR, covering both the accused entity and its affiliates, is how `/ip-legal:cease-desist` has Claude fill in the "IP portfolio" line of its pre-draft diligence memo.